**Agent's heading in the wrong direction mid-task. Fastest way to halt it from TypeScript? (Claude Managed Agents)**

Send a `user.interrupt` event through the same call used for any other client event:

```ts
await client.beta.sessions.events.send(session.id, {
  events: [{ type: 'user.interrupt' }],
})
```

The halt is not instant. The session keeps running until it reaches a safe boundary and then goes idle, so more events can arrive after the call returns. Keep reading the stream until `session.status_terminated`, or until `session.status_idle` with a `stop_reason.type` other than `'requires_action'`.

One exception applies: a `user.interrupt` sent while the session is paused at its budget is accepted and ignored, and it never appears on the stream.